Bridging Discord to an open Claude Code session through a channel (an event-pushing MCP server, in research preview) calls for a bot that has a token and one privileged setting turned on. The token comes from the **Reset Token** button in the **Bot** section, where you also create the bot's username. The setting is **Message Content Intent**, listed under **Privileged Gateway Intents**. All of this starts in the Discord Developer Portal, by clicking **New Application** and giving the application a name.